**Q: I added a workspace to my Claude API telemetry destination and its spans stopped arriving. Doesn't adding a workspace always turn export on?**

No. What the add does depends on the type of the destination's workspace list. With the beta Claude API endpoint `POST /v1/organizations/telemetry_destinations/{destination_id}/workspaces/{workspace_id}`, the two list types give opposite results:

- Under `include`, the added workspace's spans start going to the destination.
- Under `exclude`, the added workspace's spans stop going to the destination.

Your symptom matches an `exclude` list: putting the workspace on it told the destination to leave that workspace out. Before you call the endpoint, confirm whether the destination uses `include` or `exclude`, since the same request enables export in one case and ends it in the other.